**`date` parameter of Get Artifact Activity**

The `date` query parameter of the Claude API endpoint `GET /v1/organizations/analytics/artifacts` picks the single day whose artifact-creation activity is returned. It is required, it is interpreted as a UTC date, and it is written in YYYY-MM-DD format. The earliest value it accepts is 2026-01-01.

```bash
curl -G https://api.anthropic.com/v1/organizations/analytics/artifacts \
    -H 'anthropic-version: 2026-10-21' \
    -H "Authorization: Bearer $ANTHROPIC_API_KEY" \
    -d 'date=2026-09-01'
```